**Letting each Claude Desktop user choose the billed Console organization**

To have every user authenticate personally and select which Claude Console organization pays for their usage, deploy a Claude Desktop managed profile that selects the Claude API and configures no static API key and no credential helper. The resulting method is Claude Console sign-in. Deploying such a profile doesn't reset existing Console sign-ins: a user who signed in that way earlier stays signed in under the same Console organization up to the next time Claude Desktop asks for a sign-in.